**My Managed Agents config sets nothing but `advisor`, so the agent can't spawn other agents, right?**

It can. In a `multiagent_20261001` block of Claude Managed Agents (beta; this type isn't on Amazon Bedrock), `subagents` and `workflows` both default to enabled. An agent created with just the advisor, a model it consults for guidance, may therefore also delegate to inline agents, meaning ones it defines itself. It may start workflow runs too, which execute multi-agent programs in the background.

If you want an agent that takes advice but performs every step on its own, disable the two settings explicitly:

```json
{
  "multiagent": {
    "type": "multiagent_20261001",
    "advisor": { "type": "enabled", "model": "claude-opus-5-6" },
    "subagents": { "type": "disabled" },
    "workflows": { "type": "disabled" }
  }
}
```